**Trace: three computer use calls through a Python dispatcher**

Suppose Claude Opus 5.5, using `computer_toolset_20260801` on the Claude API, returns a text block followed by three `tool_use` blocks: `left_click` with input `{}`, `type` with `{"text": "invoices"}`, and `screenshot`. The application has a handler function for each action and picks one by name:

```python
def click(coordinate=None):
    if coordinate is None:
        return "clicked at current cursor"
    x, y = coordinate
    return f"clicked at ({x}, {y})"

def type_text(text):
    return f"typed: {text}"

def capture_screenshot():
    return [{
        "type": "image",
        "source": {"type": "base64", "media_type": "image/png", "data": PLACEHOLDER_PNG},
    }]

def handle_computer_action(name, tool_input):
    match name:
        case "screenshot":
            return capture_screenshot()
        case "left_click":
            return click(tool_input.get("coordinate"))
        case "type":
            return type_text(tool_input["text"])
    raise ValueError(f"Unknown or unimplemented member: {name}")
```

These handlers are stubs. A real executor drives the display and replaces `PLACEHOLDER_PNG` with the captured screen.

The processing code iterates over `response.content` in order:

1. The text block matches `if block.type != "tool_use" or block.toolset_name != "computer": continue` and is passed over.
2. For `left_click`, the code starts a `ToolResultBlockParam` as `{"type": "tool_result", "tool_use_id": block.id, "toolset_name": "computer"}` and fills `content` from `handle_computer_action(block.name, block.input)`. The `coordinate` is optional, so `.get` returns `None`, and the click lands where the cursor already sits. The content is the string `clicked at current cursor`.
3. For `type`, the handler reads `tool_input["text"]` and returns `typed: invoices`.
4. For `screenshot`, the return value is a list with one `image` block holding base64 PNG data.

The same assignment serves all three calls, because `content` in a computer `tool_result` may be a string or a list of content blocks. A full implementation adds a `case` for every other action type that Claude might request, such as `scroll` or `key`.